**Which event carries a subagent's report back to the coordinator in Managed Agents?**

On the primary stream, which is the session-level stream showing the coordinator's trace, it's `agent.thread_message_received`. In Claude Managed Agents (beta) multiagent sessions, each agent runs in its own thread with its own event stream, and this event means that a message from another thread arrived on the thread whose stream you are reading.

Its payload includes `from_session_thread_id` for the sending thread, `from_agent_name` for the sending agent, and `content` for the message. When the primary stream carries the event, an agent sent something to the coordinator. That message can be a report or a question, so read `content` before assuming the delegated work is complete.